**My users type `/summarize` in our chat tool, and I cap runs with `maxTurns` in the TypeScript Agent SDK. I assume I just set both on the managed agent definition?**

No, both move into your client when you migrate to Claude Managed Agents (beta). Handle slash commands and output styles at one of two points: before you send the `user.message` event that carries the user's input, or after you receive an `agent.message` event with the agent's reply. For `/summarize`, your code would turn the command into the text you want the agent to read and then send that text as `user.message`.

The turn cap works the same way. The Claude Agent SDK option `maxTurns` (`max_turns` in Python) is replaced by a count of turns that your client keeps itself.